**Q: Claude keeps passing dates to my scheduling tool in whatever format it likes, and it fills in optional fields I rarely want. My description is already long. Can I just show it what a good call looks like?**

Yes. A tool definition in the Claude API can carry an `input_examples` array, where each item is a sample input for that tool. Claude uses the samples to see which formats to use, when optional parameters belong in a call, and how nested inputs are structured. For your scheduling tool, write dates the way you want them and include an example that omits the optional fields.

Budget for the cost, because examples add to prompt tokens. An example with a few flat values adds about 100 tokens, and one with nested objects adds about 200.